**I don't work in engineering, so I assumed agentic coding priorities are purely a matter for the dev team. Is that how Anthropic's 2026 Agentic Coding Trends Report sees it?**

That assumption doesn't match the report. Anthropic's 2026 Agentic Coding Trends Report names four areas that demand immediate attention from organizations planning for 2026, and the third is extending agentic coding beyond engineering. The aim it gives is to empower domain experts across departments. The report therefore treats agentic coding, in which AI agents write code under human direction, as something organizations should bring to subject specialists outside the engineering group as well.